**Can I get live output while the Python tool runner handles my tools?**

*I use the tool runner in the Anthropic Python SDK so I don't have to write the tool loop myself. Can it stream, or do I have to wait for every turn to finish?*

It can stream. Pass `stream=True` to `client.beta.messages.tool_runner(...)`, the SDK's beta helper that runs the tool-calling loop. Each iteration then yields a stream for one turn, which you consume event by event. Once the events are done, `stream.get_final_message()` returns the accumulated message for that turn.

```python
runner = client.beta.messages.tool_runner(
    model="claude-opus-5-6",
    max_tokens=64000,
    tools=tools,
    messages=messages,
    stream=True,
)
for stream in runner:
    for event in stream:
        print(event.type)
    message = stream.get_final_message()
```